**Blocking claude.ai account plugins in Claude Code terminal sessions**

Plugins from a member's claude.ai account can load when that member runs Claude Code in a terminal. An administrator who does not want those plugins in the organization's terminal sessions can prevent them from loading there. The control is enforced through managed settings, where organization-wide plugin rules are kept, and the key for it is named `syncClaudeAiPlugins`.